**A starting order for learning the Zoom Video SDK on Windows**

Someone new to the Zoom Video SDK for Windows should learn the basic flow first and only then pick a raw data capture sample. That is the recommendation of the Video SDK Windows samples reference in the Zoom plugin for Claude. The second step depends on what the developer needs: `VSDK_getRawVideo` for capturing raw video, or `VSDK_getRawAudio` for capturing raw audio. The sample named for the first step, a minimal session join, is `VSDK_SkeletonDemo`.